**Getting one complete message from a very long Claude request**

A developer needs a high output limit and has no use for partial output, so the call is made without streaming, and the Claude SDK rejects it. The SDK can turn down non-streaming requests that might last more than 10 minutes, with each SDK having its own threshold. Streaming gets around the refusal of a large `max_tokens`: stream the request, then let the SDK's helper gather the final message.